A backend developer at a furniture retailer is filling in the configuration file for a dashboard that shows what the support agents have been working on. The company uses Claude through AWS, and Tomás has a field for the address and a variable holding the AWS region. He is unsure where the region belongs.

It belongs in the hostname. On Claude Platform on AWS, the List Sessions endpoint of the Claude API, which returns Managed Agents sessions and is in beta, is called with `GET` at this URL:

```
https://aws-external-anthropic.$AWS_REGION.api.aws/v1/sessions
```

The value of `$AWS_REGION` sits between `aws-external-anthropic` and `api.aws`, and the path stays `/v1/sessions`. Tomás builds the address from his region variable, signs the request with AWS SigV4, and sends the headers `anthropic-version: 2026-10-21` and `anthropic-beta: managed-agents-2026-04-01`, plus his AWS session token and workspace ID.